Recipients of a risk detection email may find that it has no link to the console. On a self-hosted Claude Managed Agents server, that symptom points to one of the email settings. The fix takes two steps: give a value to `console.url`, and then apply the change to the server.